Access reviews for Claude Enterprise can run without any contact with conversation content. A read-only integration looks at the org directory and activity feed exposed by the Claude Compliance API, matches each account with the real identity behind it, and flags orphaned accounts, dormant access, and out-of-band (non-SCIM) group grants. This identity governance integration comes from Torch Security, and a Torch Security setup guide explains how to connect it.